**Output the model thinks the user can see**

A coding product folds command results out of view. Claude Fable 5.1, never told about this, might execute a command purely to display something to the user, who sees little or none of it. The model needs to hear that the output is visible only to itself and that anything the user must read belongs in its reply. Send that reminder every time hidden tool output goes back, placed right after it. The vehicle is a turn-scoped system message, a beta Claude API feature (header `mid-conversation-system-clear-at-2026-08-21`): a `role: "system"` entry in `messages` with `clear_at: "next_user_message"`.